**Failing Microsoft 365 write calls from tools that are still listed**

Users of Claude Desktop on 3P may see write tools for the remote Microsoft 365 connector that fail whenever they are called. This is the expected state once the write scopes have been revoked in Microsoft Entra: the permission is gone while the tools remain in the session. An administrator who wants the tools to disappear as well must block them in Claude Desktop. The block is set per tool in managed configuration, through `toolPolicy` on the connector's `m365` entry.